**Audit, version-control sync, Activity Feed: these all sound like the same Claude Tag thing to me. Which one do I reach for?**

Pick by the question you're asking, because each answers a different one.

- "What applies in this channel, and where are our Bundles attached?" Run a settings audit through the Claude Tag API (beta, Claude Enterprise organizations only). A Bundle is a named set of access such as connectors and repositories.
- "Do our channels match the configuration we maintain?" Sync settings from version control.
- "Who changed this setting?" Use Claude Tag Activity Feed events.

If an audit shows Claude turned off by a workspace and you want the person responsible, move on to the Activity Feed events.